**The cloud setup ran, but the link check fails at once**

Priya runs infrastructure for a recipe-planning app that uses Claude. She pasted the setup into her company's cloud account, switched back to the browser within seconds, and got an error saying that access couldn't be confirmed.

She is linking a cloud account in Claude Platform's Verification Portal, which accepts an AWS account, a Google Cloud project or an Azure subscription. The message “Couldn’t verify access” during linking can come down to timing, because the cloud can take about a minute to apply the setup. The first step is to wait a minute and then click **Try again**.

If the check fails again, Priya should go through the likely causes that the portal lists below the message. Clicking **Back to instructions** brings the setup up again so that she can compare it with what she ran.